**An acquired team never appears in the digest**

A video streaming company bought a smaller studio and added its engineers to a monthly digest of coding-assistant activity. The original staff show sessions and commits. The new group, who run Claude Code through Amazon Bedrock every day, show nothing, and the digest's author suspects a bad join on employee IDs.

The gap is a known limitation. The Claude Enterprise Analytics API does not return Claude Code activity for usage that goes through Amazon Bedrock. Since the activity is not in the response, rewriting the join will not surface it.

The digest should record which teams reach Claude Code through Amazon Bedrock and label them as not covered. Printing zeros for them would read as disuse, and counting them in a company-wide adoption percentage would drag the figure below reality.